**Mode and on/off keys in the Locked down profile**

The Locked down security profile, an example configuration of Claude Desktop on third-party (3P), sets `deploymentMode` to `3p` and gives these keys boolean values:

| Key | Value |
| - | - |
| `disableDeploymentModeChooser` | `true` |
| `disableEssentialTelemetry` | `true` |
| `disableNonessentialTelemetry` | `true` |
| `disableNonessentialServices` | `true` |
| `disableAutoUpdates` | `true` |
| `modelCatalogEnabled` | `false` |
| `isLocalDevMcpEnabled` | `false` |
| `isDesktopExtensionEnabled` | `false` |
| `skillCreationEnabled` | `false` |
| `userPluginMarketplacesEnabled` | `false` |
| `userPluginUploadsEnabled` | `false` |
| `scheduledTasksEnabled` | `false` |

It is meant for air-gapped or maximally restricted environments, and administrators adjust it rather than select it as a preset.